A veterinary clinic's appointment-reminder writer calls the Claude API, and its developer planned to ship whichever tested setup came back quickest. That single pick hides whether the speed was bought with money. A measured latency search, which weighs many changes on an eval covering the workload within an approved budget, ends with two results instead.

A configuration here is one mix of model, effort and thinking, and an eligible one clears the quality bar, holds any limit on a second wait and stays within the cost limit per task. The fastest eligible configuration on the chosen wait is taken twice. The first pick comes from those costing no more per task than the baseline, the current setup. The second comes from all eligible configurations. When the clinic's cost limit is no higher than today's cost, one configuration fills both places, and the report states that.